A setup token and your own certificate authority (CA) lead to different routines for later Argo CD syncs of a Claude Enterprise MCP tunnel stack. When a setup token is used, the setup component stops making API calls after its first successful run, so subsequent syncs work with no token present. When your own CA is used, you have a task after the first sync: add the value below to your chart values and sync again.

```yaml
setup:
  skip: true
```